Sofia is choosing a backup model for her team's Opus 5.5 sessions in Claude Code on Amazon Bedrock, to take over when a safety classifier flags a request. Her plan was to grab any older Opus ID already enabled in the account.

Automatic model fallback on Bedrock, Google Cloud's Agent Platform, and Microsoft Foundry has a size rule: the fallback model's context window must be at least as large as the session's. Fable models, Opus 5 and later, and Sonnet 5.5 and later default to the 1 million token (1M) context window on these providers, so the fallback should default to 1M as well. Opus 4.8 in `ANTHROPIC_DEFAULT_OPUS_MODEL` qualifies, as does Sonnet 5 in `ANTHROPIC_DEFAULT_SONNET_MODEL`.

```bash
export ANTHROPIC_DEFAULT_OPUS_MODEL="<Opus 4.8 model ID>"
```

The ID that Sofia pins must be one that Claude Code can match to the model.